Seventeen models support keep-tail compaction on two platforms alike: Claude Haiku 5.5; Claude Sonnet 4.6, 5, 5.5 and 5.6; Claude Opus 4.6, 4.7, 4.8, 5, 5.5 and 5.6; Claude Mythos 5, 5.1 and 5.2; and Claude Fable 5, 5.1 and 5.2. This beta (`compact-2026-09-04`) replaces early turns with a summary block and resends the newest turns unchanged. The platforms with this identical coverage are Microsoft Foundry (hosted on Anthropic) and Claude Models on Google Cloud (Google managed).